**Finding who belongs where in Claude Enterprise**

Building a user list for eDiscovery, feeding a reporting dashboard, or checking group membership against an external system of record all start with the same data: which organizations are linked, who is in each, which roles each defines, and who belongs to which group. For a Claude Enterprise organization, that data comes from the Compliance API directory endpoints. Group coverage includes both RBAC (role-based access control) groups and those provisioned by SCIM, the System for Cross-domain Identity Management.